Matching prompt style to output is one of the formatting techniques for current Claude models, including Claude 4.6 and later models and Claude Haiku 4.5. The formatting of a prompt might influence the formatting of the reply. In practice, taking the Markdown out of a prompt can reduce how much Markdown Claude produces. The effect is a possible influence and not a guarantee, so for more control over Markdown, add explicit and detailed formatting guidance.